# Review comments on a draft IT note about signing out of Claude for M365

**Draft line:** "Signing out once removes every credential from the computer."

This overstates it. Signing out deletes the browser copy of the sign-in, the second copy in Office-provided storage, and the connector tokens, but only from the storage the add-in is using. Claude task panes that share that storage are signed out as well. Each Office app on macOS has its own storage, and two apps on Windows can be separate, so such an app keeps its sign-in and connector tokens until the user signs out in it. Tokens kept by Microsoft's sign-in library survive a sign-out.

**Draft line:** "We manage the add-in from the Enterprise Admin Console, so Graph tokens never touch local storage."

Narrow this. For a member signed in to Claude for Outlook with that organization, new Microsoft Graph tokens stay in memory. Tokens the library stored earlier remain, and an Amazon Bedrock sign-in still puts its tokens in local storage, among them a Graph access token with `User.Read`.

**Draft line:** "The sign-in is one access token."

It depends on the method. A Claude account sign-in is an access token plus a refresh token that obtains a new access token. A Vertex AI sign-in is a Google refresh token with the `cloud-platform` scope, stored with the OAuth client ID and client secret that the administrator configured.

**Draft line:** "Gateway tokens refresh themselves."

Only a token from a bootstrap endpoint is fetched again: whenever the add-in loads, after the gateway rejects a request as unauthorized, and shortly before any expiry the endpoint declares, with further attempts at growing intervals while that fetch fails. A gateway token or API key that an administrator configures directly is held until the administrator changes it.